**Briefing: what breakdown-to-next-report delivers, and in what form**

Breakdown-to-next-report is a skill in the Claude for Manufacturing plugin that takes a machine breakdown through diagnosis and into the next morning's production report.

**Contents.** A run delivers:

- the ranked candidate causes, each with its evidence and the test that tells it apart from the others
- the cited history behind each candidate
- a plain statement of what the sensor data showed
- the PM (preventive maintenance) plan adjustment, drafted for the planner
- the structured downtime record that flows into the next report
- a required figures block
- the maintenance section of the Operations command-center page

**Documents.** Claude is told to print each document in the reply, in full. An additional saved copy is allowed as Word or Excel, never `.txt`. A file in place of the reply is not allowed: the person reads the reply, and a document that exists only on disk "has been neither seen nor checked."

**Records, memory and approvals.** Three rules follow `../../shared/replies.md`. A record handed to another skill is saved and summarised and is never pasted as raw YAML. Memory blocks are written where the plant's memory lives. The name on an approval is asked for and is never taken from the account.

**Counts.** The figures block covers how many maintenance records the asset has, how many of them carried usable notes, and how many downtime events and minutes there are. Each number is printed from a query run in the current session and listed alongside that query, and the prose quotes it rather than retyping it, per `../../shared/computed-figures.md`. The skill's stated reason is that a chain summary is the place where a count most often drifts from the step that produced it.